The Zoom Plugin's Team Chat API Selection Guide sorts Zoom Team Chat integrations into two types, and each type has its own API, authentication method and endpoints. A user-type integration uses the Team Chat API, authenticates with User OAuth, and calls `/v2/chat/users/...` endpoints. A bot-type integration uses the Chatbot API, authenticates with Client Credentials, and calls `/v2/im/chat/messages`. The guide calls picking between the two types the critical first decision.